**`ant models list --format explore`**

`ant models list --format explore` lists Claude API models and shows them in the interactive explorer of the `ant` CLI. The explorer is a TUI (text-based terminal interface) built around folding and searching, intended for browsing large responses. The arrow keys expand and collapse nodes, `/` starts a search, and `q` quits.

```bash
ant models list --format explore
```